# How to build the allow form on a connector's permission screen

When people sign up with Claude (a Beta Service) while adding your connector, they pass through your permission screen, the page on which they let an OAuth client access their account with you. Build it in this order.

**1. Render it for every request.** The `idp_hint=claude` parameter is no reason to skip it. Anyone can append that parameter, and this screen is the person's chance to see whether the client is really Claude.

**2. Display three details.** Show the client's name, the host of its `redirect_uri`, and the email address of the person's account with your product. The address matters because a browser can be tricked into logging in to the wrong account, for example through an emailed sign-in link.

**3. Make the allow button a `POST` form.** Cover it with your cross-site request forgery (CSRF) protection, using a token tied to the session.

**4. Put the displayed account's ID in the form.** On submission, compare it with the account logged in to this browser's session:

| Comparison | Response |
| --- | --- |
| The IDs match | Continue |
| The IDs differ | Show the login page, or show the screen again for the logged-in account |

**5. Block framing.** Other sites must not be able to show the screen in a frame.

**6. Pick the redirect status.** Any redirect after the form uses 302 or 303. A 307 would send the form's contents to the client.

**7. Shrink the window and test.** The screen might open in a small browser window or on a phone, so confirm that the details and the button work at that size.